**Many companies run MCP tunnels. What stops our Claude tool calls from landing on a neighbor's proxy by mistake?** Asking about Claude Enterprise, honest faults only.

The TLS session between Anthropic and your proxy covers this case: a routing fault can't send your request to another customer's proxy. In that session, Anthropic verifies the proxy's server certificate against your tunnel's own certificate authority (CA) certificates, counting those that aren't revoked or expired, and the private keys behind them stay with you. This guarantee concerns routing faults. It doesn't extend to an attacker who deliberately impersonates your proxy with stolen credentials, such as a connect token together with a setup token.